Priya is starting a small internal tool and wants to know whether Claude's developer platform has a place in its API for grouping the credentials that her work depends on, and where in the reference she should look. The answer is the Vaults API, which sits in the beta part of the Claude API reference on platform.claude.com.

It works at two levels. Endpoints under `/v1/vaults` manage the vaults themselves. Endpoints under `/v1/vaults/{vault_id}/credentials` manage the credentials held inside one particular vault, which explains why every credential path includes a `vault_id`.

```
/v1/vaults                            vaults
/v1/vaults/{vault_id}/credentials     credentials in one vault
```

Priya can plan her client around these two path prefixes, keeping in mind that the Vaults API is documented as beta.